**One code shown, but the error text lists several problems**

*A plugin in my marketplace validation report has a long `error` describing a few different issues, yet there's a single `error_code`. Bug?*

That's intended behavior in the Claude Enterprise Plugins API. Each `plugin_errors` entry has one `error_code`. When the plugin has multiple problems, the code belongs to the first of them, while `error` joins the messages of all of them. Read `error` for the full picture.

Every finding carries a stable code, located in one of three places: `manifest_error_code` when nothing could be validated at all, `error_code` on each `plugin_errors` entry, and `error_code` on each warning. A single-problem entry looks like this:

```json
{
  "name": "deploy-helper",
  "error": "The plugin has a top-level bin/ directory.",
  "error_code": "marketplace_sync_bin_directory_not_allowed"
}
```